Data that you load during an analysis remains loaded from one step to the next in Claude Science in Claude, but an idle chat running in the cloud may have that data cleared. Running on your own computer or cluster keeps it loaded for longer. This behavior is what replaces persistent kernels from the old, closed Claude Science desktop app.